A research agent on the Claude API might send the same long list of tool definitions on every call, use only a few of them for most tasks, and carry each earlier search result forward turn after turn. A cost reviewer reading its code would count the schema tokens, decide whether all requests require all tools, and see whether large results build up as the loop deepens. Those are the tools and loop checks of a code-based cost profile.